The server mints the URL of each published Claude Code artifact. For refreshes of a project status page to keep arriving at one address, that URL has to be saved once the first publish is done, and Anthropic's project-artifact plugin does this. To help other people locate the page, the project-artifact README advises a bookmark or an entry in the team's hub.